A sales engineer at a workflow-automation vendor hands over three new contracts, and none matches the onboarding script's assumption of one fresh identity record per client. A bakery chain already has a record and wants to keep it. A startup only purchases API access. A consultancy uses Claude internally and also serves it to its own customers.

All three want Enterprise Frontier Safeguards (EFS) on Amazon Bedrock, which keeps retained prompts and responses in customer-controlled storage. The record is a user profile, which identifies an end customer to Anthropic, and each case changes how it is handled.

For the bakery chain, the vendor marks the existing profile as eligible and creates no new one. For the startup, which buys API access from the platform, the profile's access type is set to `passthrough`. The consultancy needs two user profiles, because only its internal use gets EFS.